Finding peaks whose accessibility differs between treated and control cells, or between two clusters, is done with one call on a trained PeakVI model in the scvi-tools skill of Anthropic's Bio-Research plugin. A comparison of conditions in single-cell ATAC-seq data looks like this:

```python
da_condition = model.differential_accessibility(
    groupby='condition',
    group1='treated',
    group2='control'
)
```

For clusters, only the arguments change, for example to `groupby='leiden'` with groups `'0'` and `'1'`. In both cases the grouping column and the two group labels are passed to `differential_accessibility`.